# Reference card: the numbers in Workload Identity Federation

Workload Identity Federation (WIF) exchanges a JWT from your identity provider, called the assertion, for an Anthropic access token. These are its numeric limits.

| Number | What it limits |
| --- | --- |
| 1 to 255 | Characters in the `name` of an issuer, rule or service account. |
| `443` | The only port, explicit or default, for a URL that Anthropic connects to. |
| 16 KiB | The largest assertion that Anthropic accepts. |
| 30 seconds | The clock-skew leeway on `exp`, `nbf` and `iat`. |
| `60` to `86400` | The integer range of `token_lifetime_seconds`, whose default is `3600`. |
| 1 hour | The default ceiling on the assertion's `exp` minus `iat`. |

The last two rows are independent settings. `token_lifetime_seconds` is a resource field, and Anthropic rejects an out-of-range value at request time. The ceiling on the incoming JWT's lifetime belongs to the issuer and can be configured per issuer in the Claude Console.

Each number comes with conditions that are not numeric:

- A `name` must also match `^[a-z0-9-]+$`, which rules out uppercase letters, underscores and spaces.
- An `issuer_url`, `jwks.discovery_base` or `jwks.url` that Anthropic connects to must also use `https` and a public DNS hostname resolving to public IP addresses. IP literals are refused. A failure returns `400 invalid_request_error`, and the message starts with the field name.
- An assertion within the size limit is still rejected if it lacks `sub`, or if its header has no `kid` matching a key in the issuer's JSON Web Key Set (JWKS).
- The leeway softens the time comparisons only. Both `iat` (not in the future) and `exp` (in the future) must be present.